The morning-plant-pulse lockout list in Claude for Manufacturing, which names machines to lock out, has fixed rules for removal. A machine comes off once it reports good output two or more days later. One with no output rows comes off after 7 days, or after 30 while another record shows it down, unless the stop or order is still open. An open repair order or open stop that says "seized" in the newest export keeps the machine listed. A diagnosis never takes a machine off.